Three things can change while a customer chats with a food truck's ordering bot on Claude Haiku 5.5: the lunch rush calls for shorter replies, the truck moves to another street, and the count of remaining tacos drops. The developer has been writing a separate hack for each.

All three are operator instructions that arrive after the conversation has started, which is the job of a mid-conversation system message in the Claude API: a `{"role": "system", "content": "..."}` entry appended to `messages[]`. The short-reply rule is a mode switch, the new street is updated context, and the taco count is dynamically injected state.

```json
{"role": "system", "content": "Terse mode enabled - keep responses under 40 words."}
```

Content is text-only, so a photo of the new menu board cannot go in it. The feature works only on supporting models and platforms. Claude Haiku 5.5 is a supported model, and the developer still has to confirm the platform.